A plumber searches for his own company from his office and sees it near the top. He suspects that a homeowner a few neighborhoods away sees something different, and he has no wish to drive around town repeating the search.

What he needs is a geo-grid scan, which checks a business's visibility from dozens of surrounding coordinates simultaneously. The Local Falcon MCP server, a plugin in the Claude marketplace that connects Claude to a Local Falcon account, can run these scans and can retrieve scan reports with AI-powered analysis. Its scan tools include these four:

```
runLocalFalconScan
listLocalFalconScanReports
getLocalFalconReport
listLocalFalconAutoScans
```

As the names indicate, `runLocalFalconScan` runs a scan, `listLocalFalconScanReports` lists scan reports, `getLocalFalconReport` fetches a report, and `listLocalFalconAutoScans` lists auto scans. One scan gives the plumber a view from many points around his business at once.